**Do I have to list my plugin's background monitors in plugin.json?**

*I dropped a `monitors/monitors.json` file into my Claude Code plugin. Will it get picked up, or does the manifest need an entry for it too?*

It gets picked up without one. A monitor is a shell command that Claude Code keeps running in the background for a plugin, and when `plugin.json` has no `experimental.monitors` key, Claude Code loads `monitors/monitors.json` if the file is there. You only need the key when the definitions live somewhere else. In that case `experimental.monitors` accepts one of two values: a path to a `.json` file, or the array of monitor entries written inline in the manifest. Note that the key sits under `experimental`, and that setting it replaces the default location.